A reply written in the user's voice, a quick read of the lead and a suggested next step are what a user gets by pasting a conversation into Claude with the Instagram plugin. Pasting is one of two routes that the plugin's Claude marketplace listing describes; the other is signing in with Instagram.